Wei has just taken over a colleague's meeting app. While reviewing it, he finds two spellings of what looks like the same join call and assumes that one is a typo.

Both spellings are correct in the Zoom Windows Meeting SDK, because the breakout room join and leave methods differ by role in casing and in arguments. `IBOAttendee`, the Attendee role held by regular participants, uses `JoinBo()` and `LeaveBo()` with a lowercase "o". These act on the assigned room, and `JoinBo()` takes no argument. `IBOAssistant`, the Assistant role that can join any room without assignment, uses `JoinBO(roomId)` and `LeaveBO()` with an uppercase "BO". Its join call needs the ID of the target room. Wei should leave both sets as written and match each to its interface.

```cpp
// IBOAttendee*
attendee->JoinBo();
attendee->LeaveBo();

// IBOAssistant*
assistant->JoinBO(roomId);
assistant->LeaveBO();
```